# Code review: moving a batch script to Claude Platform on AWS

A teammate ported a shell script that creates a Message Batch, a group of Messages API requests sent in one call. The submitted version:

```bash
curl https://aws-external-anthropic.$AWS_REGION.api.aws/v1/messages/batches \
    -H 'Content-Type: application/json' \
    -H 'anthropic-version: 2026-10-21' \
    -H "Authorization: Bearer $ANTHROPIC_API_KEY" \
    -d @batch.json
```

**Comment 1: URL and version.** Both are right. Claude Platform on AWS takes batches at `https://aws-external-anthropic.$AWS_REGION.api.aws/v1/messages/batches` with `anthropic-version: 2026-10-21`.

**Comment 2: authentication.** The bearer API key is carried over from the Claude API example. The AWS example signs the request with AWS SigV4 instead, using `--aws-sigv4`, the key pair in `--user`, and the session token in `x-amz-security-token`.

**Comment 3: workspace.** The AWS example also sends `anthropic-workspace-id`, which is missing here.

Revised call:

```bash
curl https://aws-external-anthropic.$AWS_REGION.api.aws/v1/messages/batches \
    -H 'Content-Type: application/json' \
    -H 'anthropic-version: 2026-10-21' \
    --aws-sigv4 "aws:amz:$AWS_REGION:aws-external-anthropic" \
    --user "$AWS_ACCESS_KEY_ID:$AWS_SECRET_ACCESS_KEY" \
    -H "x-amz-security-token: $AWS_SESSION_TOKEN" \
    -H "anthropic-workspace-id: $ANTHROPIC_AWS_WORKSPACE_ID" \
    -d @batch.json
```

**Comment 4: failures.** Nothing in the script inspects the response. For errors specific to the Create a Message Batch endpoint, the code is the value of `error.details.error_code` in the body, so please log that field with the status. A 403 from this endpoint can carry `linked_billing_required`, and a 429 can carry `enforced_spend_limit_reached`. Add a fallback branch as well, because any API method, this one included, can also return the general HTTP errors.